**Q: How do I install binder-gauntlet and verify that it took?**

Two commands in Claude Code install Anthropic's `binder-gauntlet` skill for de novo miniprotein binder design. The first adds the life sciences marketplace, and the second installs the plugin from it:

```
/plugin marketplace add anthropics/life-sciences
/plugin install binder-gauntlet@life-sciences
```

The Binder Gauntlet guide follows these with two checks. Ask "which skills do you have?" and confirm that the list includes `binder-gauntlet`. Then run the skill's self-test once. Its path assumes that the `anthropics/life-sciences` repository is cloned to `~/life-sciences`, as in the guide's quickstart:

```bash
python3 ~/life-sciences/binder-gauntlet/scripts/sequence_profile.py --self-test
```